A file's first store is its lasting home on a self-hosted Claude Managed Agents server. The Files API, in preview there, keeps file contents in a store that is a bucket or, for servers on one host, a directory. Each file remains in whichever store originally received it, even after the operator points the server at a different one. An operator who changes stores should keep the earlier store, and a database backup is no substitute because it doesn't include file contents.